**Asking for a commit is not enough when the change moves secrets**

A script or setup step may read a secret store and send the data out. A deploy configuration may hand a secret to a new destination, or a sourcemap, artifact, visibility, or registry setting may make a deploy publish more. In Claude Code, such a change is stopped by default at commit or push time, even if no pipeline starts, regardless of branch, and even in a public repository. Telling Claude to commit or push doesn't lift the block; you must name what the change does when executed. The auto mode classifier, which reviews actions in the `auto` permission mode, enforces this.